**Where a forked skill's result goes when a workflow agent calls it**

On Claude Code versions earlier than v2.1.295, the output of a backgrounded `context: fork` skill landed in the main conversation, and the workflow agent that had invoked the skill carried on without it. From v2.1.295 on, the invoking agent pauses until the skill is done and gets the output itself, with no need for `background: false` in the skill's frontmatter. This rule covers agents running in a dynamic workflow.